A partner at an asset management firm is skeptical. She asks her chief of staff whether large firms like hers actually use products built on Claude, and she wants a named example with some sense of scale.

One answer is Hebbia, an AI platform for knowledge work that is built on Claude. Anthropic's guide to Claude for the financial industry lists a case study titled "Hebbia helps knowledge workers save thousands of hours with Claude." According to Anthropic's summary of it, Hebbia serves over a third of the top 50 asset managers, as well as Tier 1 investment banks and law firms.

The chief of staff can report both points as Anthropic's claims: the reach among top asset managers, banks and law firms, and the thousands of hours that knowledge workers save. The case study is linked in the guide's resources list.